**How to think through where your details go when you share them with an AI**

This short procedure draws on "What does AI know about me?", a 5-minute video tutorial on Claude Academy about what an AI really knows once you have given it details about yourself.

1. **Watch the video.** Set aside five minutes for it. Its subject is the question in its title, applied to the details you hand over when you ask an AI for help.

2. **Separate what you share by how long it lasts and how far it goes.** The tutorial describes three outcomes. Part of what you share is gone when the conversation ends, because it lasts only as long as that conversation. Another part persists inside the product. A small amount could reach further than that.

3. **Keep the proportions straight.** The tutorial says "some" for the information that ends with the conversation and "some" for the information that persists in the product, but only "a little" for what could reach further. It also says *could*, which describes a possibility.

4. **Look for the control at each stage.** At every point along the path your information takes, there is usually a setting that puts you in control. The word "usually" matters here: expect to find a setting at each step, and check for it, without assuming that one exists in every case.